# Worked example: reviewing only critical files with Claude Code Action

The "Review Critical Files" workflow in the anthropics/claude-code-action solutions guide runs a pull request review only when particular files change. The mechanism is a `paths:` filter placed under the `pull_request` trigger.

```yaml
name: Review Critical Files
on:
  pull_request:
    types: [opened, synchronize]
    paths:
      - "src/auth/**"
      - "src/api/**"
      - "config/security.yml"

jobs:
  security-review:
    runs-on: ubuntu-latest
    permissions:
      contents: read
      pull-requests: write
      id-token: write
    steps:
      - uses: actions/checkout@v6
        with:
          fetch-depth: 1

      - uses: anthropics/claude-code-action@v1
        with:
          anthropic_api_key: ${{ secrets.ANTHROPIC_API_KEY }}
          prompt: |
            REPO: ${{ github.repository }}
            PR NUMBER: ${{ github.event.pull_request.number }}

            This PR modifies critical authentication or API files.

            Please provide a security-focused review with emphasis on:
            - Authentication and authorization flows
            - Input validation and sanitization
            - SQL injection or XSS vulnerabilities
            - API security best practices

            Note: The PR branch is already checked out.

            Post detailed security findings as PR comments.

          claude_args: |
            --allowedTools "mcp__github_inline_comment__create_inline_comment,Bash(gh pr comment:*)"
```

The sample filter covers `src/auth/**`, `src/api/**` and `config/security.yml`. According to the guide, this pattern is useful for compliance or security reviews.

The job setup matches the guide's basic and progress-tracking review examples. All three run on `ubuntu-latest`, request `contents: read`, `pull-requests: write` and `id-token: write`, check out with `actions/checkout@v6` at `fetch-depth: 1`, and call `anthropics/claude-code-action@v1` with `anthropic_api_key: ${{ secrets.ANTHROPIC_API_KEY }}`, a `prompt` and `claude_args`.

The prompt is where the security focus comes in. It asks Claude to emphasize authentication and authorization flows, input validation and sanitization, SQL injection or XSS vulnerabilities, and API security best practices, and to post its findings as PR comments. Two tools are allowed: `mcp__github_inline_comment__create_inline_comment` and `Bash(gh pr comment:*)`.